**After my custom worker for self-hosted Claude Managed Agents finishes a tool call, how does the output get back to the session?**

Your worker returns it as an event. Each result goes back as either a `user.tool_result` event or a `user.custom_tool_result` event.

There's a check to make before execution as well. A custom worker, meaning one you implement yourself by calling the Environments Work endpoints directly, runs only the tool calls that the session's permission policy allows. A call that the policy doesn't allow must not be executed.

The SDK workers in Python, TypeScript, and Go already do both of these things, so their `environments` code shows how it's done. Self-hosted Managed Agents workers are in beta under the header `managed-agents-2026-04-01`.